A QA engineer named Dana hears that her department's plugin catalog for Claude Code has gained a test-reporting plugin, but the copy in her prebuilt container doesn't list it. When she runs `claude plugin marketplace update <name>`, Claude Code answers `Marketplace '<name>' is seed-managed (<dir>)` and suggests asking an admin.

The right move is a request to the person who maintains the seed image, asking them to update it. Dana's catalog, a marketplace in Claude Code's terms, was pre-populated by an operator through `CLAUDE_CODE_PLUGIN_SEED_DIR`. Claude Code keeps a marketplace seeded this way read-only, so her update command can't alter it. Updating all marketplaces in bulk won't get her the plugin either, since a bulk `marketplace update` passes over the seed-managed one while refreshing the rest. The content changes when the maintainer updates the image.